**Q: Upgraded the Anthropic PHP SDK to 1.22.0 and `delivery_health.last_error` is gone from my beta telemetry destination. Where'd it go?**

It is one level deeper. Since version 1.22.0 (2026-12-16), which removed deprecated fields from beta telemetry destinations, three fields are read under `delivery_health.traces` instead of directly under `delivery_health`:

```
delivery_health.traces.last_error
delivery_health.traces.last_error_at
delivery_health.traces.last_success_at
```

Look at your delete code as well. The API's response to deleting a telemetry destination has `telemetry_destination_id` instead of `id`. These changes gave the beta resource the same fields as the generally available API, which the PHP SDK began supporting in the same release.